`downtime_by_reason` on the claude-for-manufacturing pulse day record is a list whose entries each have `reason_code`, `minutes` and `events`. Both it and `downtime_minutes_total` cover ranked records only, and both are null when the downtime export is missing. A third field, `uncoded_share`, has the shape `{events, minutes, of_events, of_minutes}` and captures downtime coded `Other` or left blank.

```yaml
downtime_by_reason:
  - { reason_code: MECH-01, minutes: 51, events: 1 }
  - { reason_code: MECH-03, minutes: 44, events: 1 }
downtime_minutes_total: 95
```